**Sequencing exercise: put these Claude API events in order**

Arrange the seven events from earliest to latest, then check the key.

A. Anthropic announced the deprecation of Claude 2, Claude 2.1, and Claude Sonnet 3.
B. Claude Haiku 3.5 became available on the Claude API.
C. The official Java SDK moved from alpha to beta.
D. PDF support reached all Claude Sonnet 3.5 models.
E. An upgraded Claude Sonnet 3.5 became available on the Claude API.
F. The Claude 1 and Instant models were retired.
G. PDF support was added for the new Claude Sonnet 3.5.

**Key: E, G, B, F, D, A, C**

- **E, October 22, 2024.** The upgraded model had to exist before G, which refers to it.
- **G, November 1, 2024.** PDF support lets Claude analyze a document's text and its visual content. This first step covered only the new Claude Sonnet 3.5.
- **B, November 4, 2024.** Claude Haiku 3.5 launched as a text-only model.
- **F, November 6, 2024.** The deprecation of the Claude 1 models had been announced on September 4, 2024.
- **D, November 13, 2024.** A third step came on December 17, 2024, when PDF support no longer needed a beta header.
- **A, January 21, 2025.** This was an announcement of deprecation covering three models.
- **C, January 31, 2025.** The Java SDK (github.com/anthropics/anthropic-sdk-java) had been released in alpha on December 17, 2024.